Ownership of a Plugin decides whether its installation setting can be deleted through the Claude API. A Plugin owned by the organization can have its organization-wide or RBAC Group setting removed, while a request that names a member-owned Plugin gets a 404. A Claude Enterprise administrator who sees that status should therefore check who owns the Plugin, as well as whether the target has its own setting. The rule applies to Remove Plugin Installation Setting in the Plugins API.